How will anyone know the rewrite is finished? A QA manager named Oleg raises this once his team approves porting its file-conversion tool to another language. The existing tests drive the tool only through its public commands.

In Anthropic's Claude Code Migration Kit, the `code-migration` skill answers with a judge: something that runs against both the old and the new code through the public surface. After feasibility is signed off and before Step 1 (creating the map and the rules), Claude confirms that a judge exists. The skill is firm: "Never start Step 1 without a judge — there's no exit condition without one."

Oleg's suite qualifies as it stands. An existing suite that is public-surface, or already written in a third language, is the judge, and it is carried to Step 6, where behavior is matched.